**Q: Someone quoted "0.8×" to argue that the top Claude tier at low effort is cheaper than the mid tier at medium. How strong is that result?**

It is half of the result. In one measured program, the top tier at low effort drew a per-run cost of about 0.8× the mid tier's medium cell in one draw and about 1.5× in another, solving more cases both times. That shows the cost bands overlap, so tier order can't be trusted to give cost order. Two limits apply. The mid cell was a single draw, and it also failed the quality floor, so even a bottom-up sweep would have escalated there. It was not an observed case of such a sweep missing a cheaper cell.